Lucia, a researcher in a genomics lab, swapped her small sample file for a much larger dataset, and her analysis agent stopped executing anything. The bucket exists and the file is there. Her developer checks the Claude Managed Agents session on Amazon Bedrock (beta API) by calling `GET /anthropic/v1/sessions/{session_id}/events` and sees a `session.error` event whose error type is `s3_copy_error`.

This type is sent when a copy failed and no more specific error type fits the cause. One such cause is an object that exceeds the `s3_object` size limits, which makes the new dataset the first suspect. Because no tool runs in the sandbox until it starts successfully, the agent cannot do any sandbox work meanwhile. The developer reads the error's `message` and `path` (a string or null) before deciding what to change.